A summary and a test plan checklist are what a pull request description includes when it is written by one particular Claude marketplace plugin. Comprehensive PR descriptions of this kind are named as a key feature in the listing for Commit Commands, the plugin whose `/commit-push-pr` command opens pull requests.